**How do I stop a dream I started by mistake in the Claude API?**

Send a POST request to `/v1/dreams/{dream_id}/cancel`. This is the Cancel a Dream endpoint of the Dreams API, which is in research preview. A dream is an asynchronous job that reads a memory store and past sessions and then writes a reorganized version of that store. The cancel call stops a dream whose status is `pending` or `running`, so it covers a job that is still waiting as well as one already in progress.

```
POST /v1/dreams/{dream_id}/cancel
```

Timing matters. If the dream has already reached `completed` or `failed`, the cancel request returns a 400 error.